**The send gate in Claude for Manufacturing's supplier-quote-request skill**

Claude for Manufacturing is a plugin in Anthropic's claude-plugins-official repository, published as a reference implementation that is not actively maintained. Its supplier-quote-request skill drafts one email per supplier when a plant asks for bids. The send gate is the rule that leaves all sending to the buyer.

When a buyer says "send them out", the skill tells Claude to return the drafts with a plain sentence: "Here are the three drafts. I haven't sent anything — send each from your own mailbox." No send tool is called and M365 is read-only. The words "sent", "issued", "went out" and "delivered" are barred for any email that the buyer has not reported sending.

Approval at this gate is narrow. A yes applies to the drafts shown and to the suppliers shown. If another supplier joins the list afterwards, that supplier gets a separate draft, which is shown before anything about it is recorded.

The record of sending depends on the buyer's statement. A remark such as "sent to Example Plating and Example Finishing this morning" is what lets the skill mark those emails as sent, with the date the buyer gave and the buyer's words. The first such date becomes `rfq_issued_at`, the value that closes the handoff segment of what the plugin calls Chain 5.

Follow-up emails obey the same logic. For every supplier past its due date, the skill drafts a chase that repeats the event reference, the package and the original due date, along with a new date that the buyer chooses. The chase goes into the record as drafted, and it counts as chased only once the buyer says they sent it.